Recovery from an Inference hooks denial differs from one Claude app to another. A denial is a block issued by a Claude Enterprise organization's AI security server before the request reaches the model. Three apps each provide a way to start fresh:

- In claude.ai, the user opens a new chat.
- In Claude Code, the user runs `/clear` to start over.
- In Cowork, the user selects **New task**, which is the option to choose when the denied content is in a file or in an earlier message.